**The null-product row shrank overnight**

*Yesterday my product-grouped cost report from the Claude Enterprise Analytics API had a sizable `product: null` row. Same dates today, and it's smaller. Is cost disappearing?*

Most likely it moved to other rows. Some usage and cost from the most recent hours has no product yet, so it lands under `product: null`. It has no user yet either, which is why `user_usage_report` and `user_cost_report` omit it at that stage. A later data refresh assigns the product, along with the user if there is one.

This matters for storage. Keeping yesterday's null row next to today's attributed rows would count the same cost twice. Whenever you request recent days again, replace your stored rows for those days instead of merging old and new.